To point a Claude Code marketplace entry at skills in a Git repository's subdirectory, the entry can use a `source` object with `"source": "git-subdir"` plus `url`, `path`, `ref` and `sha`:

```json
"source": {
  "source": "git-subdir",
  "url": "https://github.com/example-org/sdk.git",
  "path": "packages/agent-skills",
  "ref": "main",
  "sha": "<commit sha>"
}
```

Alongside it sit `name`, `description`, `author`, `category`, `strict`, `skills` and `homepage`. Together these make up the skill-bundle template, named `example-bundle`, in the anthropics/claude-plugins-official README.